**Output format of `/deploy-checklist`**

`/deploy-checklist`, a skill in Anthropic's Engineering plugin from the knowledge-work-plugins repository, specifies its output as a Markdown template. The header carries the service or release name, the date and the deployer:

```markdown
## Deploy Checklist: [Service/Release]
**Date:** [Date] | **Deployer:** [Name]
```

Four sections follow, in this order: Pre-Deploy, Deploy, Post-Deploy and Rollback Triggers. The first three hold checkbox items, while Rollback Triggers is a plain bulleted list of conditions.